Someone who wants a performance summary, some content or copy, a view of optimization opportunities, or insights about profiles can ask for any of these in conversation and have the AI answer with the full context of their Klaviyo data. That is the claim made in the Claude marketplace listing for the plugin that offers these four request types, which is named Klaviyo.